Literature search, data analysis pipelines and scientific strategy are the three areas that Anthropic's bio-research plugin says it brings together "all in one place." A researcher sees this description in a greeting that calls the plugin "Your AI-powered research assistant for the life sciences." The greeting is the welcome message that the plugin's `start` skill tells Claude to show before it checks servers or lists skills.